**sec-default makes the model's call wait**

The sec-default mod in Claude Code keeps a person's mod from using its own effects to carry out a call that the model sent until that call is allowed. The reason is that a mod's own effects open no dialog and ask no classifier. The protection is best effort, and `allowManagedModsOnly` is the control over a mod that means harm.